**Trailing command substitution after a critical path**

Claude Code's critical-path check, which protects directories such as your home directory from `rm` and `rmdir`, handles a target made of a critical path followed by a command substitution:

```bash
rm -rf ~/$(cmd)
```

Claude Code evaluates the path that would be left if the substitution expanded empty. In this example that path is your home directory, so the command counts as a critical-path removal.